"Every claim cites a source URL" and "No placeholder text, TODOs, or empty sections remain" are criteria that can be checked against a finished report. Others of the same kind require a single `report.md` in `/mnt/session/outputs/`, a summary table with one row per competitor, and prices current as of the run date, each row saying where it was read from. Written as a Markdown list, they make a text rubric for a `user.define_outcome` event in Claude Managed Agents (beta), sent here from TypeScript.

```typescript
await client.beta.sessions.events.send(session.id, {
  events: [
    {
      type: "user.define_outcome",
      description: "Write a competitor-pricing report as report.md",
      rubric: {
        type: "text",
        content: `- Output is a single \`report.md\` in /mnt/session/outputs/
- Every claim cites a source URL
- Includes a summary table with one row per competitor
- Prices are current as of the run date and each row says where it was read from
- No placeholder text, TODOs, or empty sections remain
`,
      },
    },
  ],
});
```